Debugging a slow Claude API request or tracking token spend and latency does not require a new tool when an organization already runs one of Anthropic's observability partners. Traces from the Claude API and the Anthropic SDK use OpenTelemetry, a vendor-neutral standard. For AI-powered observability with security, the named partner is Datadog. Dynatrace, Honeycomb, and New Relic are further observability platforms on the partner list that receive these traces.